The file ~/.kobiton/.credentials is where the Claude marketplace's Testing plugin writes a user's credentials for Kobiton, the mobile testing platform that the plugin connects Claude to. Those credentials are fetched from the authenticated MCP server before being written to that path. Both steps, fetching and writing, are carried out by one command, /setup:

```
/setup
```